Keeping each matter's work separate depends on the `## Matter workspaces` setting in the practice-level CLAUDE.md. When it is enabled, Claude is told never to read another matter's files unless `Cross-matter context` is `on`, to save outputs under `~/.claude/plugins/config/claude-for-legal/commercial-legal/matters/<matter-slug>/`, and to load the active matter's `matter.md`. If no matter is active, it asks, and the user can run `/commercial-legal:matter-workspace switch <slug>` or say `practice-level`. In-house users have the setting disabled by default and get practice-level context. These instructions appear in the amendment-history skill of the commercial-legal plugin in Anthropic's claude-for-legal repository.